Visitors to an apartment-hunting site occasionally see the assistant's answer displayed under the heading "How I got here," with the answer area left blank. The code treats whatever block streams first as Claude's reasoning.

That assumption doesn't hold on the Claude API. Setting `display` to `"summarized"` in the `thinking` parameter requests a summary of Claude's thinking, but the thinking block is optional. Claude can skip thinking, and the stream then begins with text.

The fix is to route content by type rather than by position. In the Python SDK, on a `claude-opus-5-6` stream with `thinking={"type": "adaptive", "display": "summarized"}`, the app can open the reasoning heading only when a thinking block really starts:

```python
for event in stream:
    if event.type == "content_block_start":
        if event.content_block.type == "thinking":
            print("How I got here")
```

Summary fragments come as `thinking_delta` and answer fragments as `text_delta`, so each goes to its own area whichever arrives first.